**Sizing problem: fitting a 450 kB runbook into a memory store**

An operations team wants its Claude Managed Agents agent to start with the team's runbook already at hand. The tool for this is a memory store (beta), a set of text documents that persists across sessions and can be pre-loaded, optionally, before any agent runs.

*The limits.* One memory may hold up to 100 kB, roughly 25k tokens. One store may hold up to 10,000 memories.

*The arithmetic.* A 450 kB file is too large for a single memory, and dividing by 100 kB gives a minimum of five pieces. Five near-full files would fit, but the recommended structure is many small files with a narrow focus. Splitting by procedure yields 60 files averaging 7.5 kB, far below both caps.

*The code (Python SDK, with `client` already initialized; two of the 60 procedures shown).*

```python
store = client.beta.memory_stores.create(
    name="Ops Runbook",
    description="One file per operational procedure.",
)

procedures = {
    "/restart_queue.md": "Drain the queue, then restart workers one by one.",
    "/rotate_logs.md": "Rotate logs weekly and keep four archives.",
}
for path, content in procedures.items():
    client.beta.memory_stores.memories.create(
        store.id,
        path=path,
        content=content,
    )
```

The first call takes a `name` and a `description` and returns an object whose `id` starts with `memstore_`. That ID is the first argument of each seeding call, followed by `path` and `content`, and it is also what the team passes later to attach the store to a session. A C# or Go version would use the field names `Name`, `Description` and `ID`.